The security manager of a regional retail chain wonders whether his team qualifies for Anthropic's restricted partner program, and what he can use if it does not. The program is Project Glasswing, through which Anthropic limits initial access to Claude Mythos Preview and Claude Mythos 5. According to Anthropic's cybersecurity solutions page, Glasswing partners maintain critical infrastructure or software the world depends on, where a successful attack would be catastrophic.

For teams outside that group, Anthropic made two statements. It said it was working toward steadily expanding access to Claude Mythos 5 through a trusted access program and would share more soon, which describes work in progress. It also said that Claude Security, the open-source reference tools and the practices emerging from Project Glasswing are available to all security teams, so the manager can start with those.